Managed Agents' `web_fetch` tool (Claude Managed Agents is in beta) retrieves web pages, but only from URLs the session has already seen in an accepted place. Five places qualify. They are a user message's text, including end-user text your application relays; the description on a `user.define_outcome` event; the address of a web search result; the text of a non-PDF page that `web_fetch` returned earlier, provided the full URL is shown there; and the result text of a custom tool that Claude called directly. A custom tool result marked `is_error: true` does not qualify.